**Keep, remove or edit: a decision guide for `agents/sandbox-demo.md`**

Anyone adapting the Docker self-hosted sandbox demo from the anthropics/claude-quickstarts repository (`managed-agents/self-hosted-sandboxes/docker`) has to decide which lines of the agent file can change. The file, `agents/sandbox-demo.md`, holds YAML frontmatter for the agent's configuration and prose for its system prompt. Two blocks of the frontmatter have opposite rules.

```yaml
metadata:
  anthropic_quickstart: self-hosted-sandboxes/docker
  anthropic_cookbook: claude-quickstarts/self-hosted-sandboxes
tools:
  - type: agent_toolset_20260401
```

**Should the `tools` entry stay?** Yes. It is required, and the type has to be `agent_toolset_20260401`. In this demo each session's container runs `ant beta:worker run` as its entrypoint, and that worker serves exactly this toolset from inside the container.

**Would a server-default toolset do instead?** No. Such a toolset includes tools that the worker does not own, so the session stalls while it waits on them.

**Can `anthropic_quickstart` be deleted?** It can. Its value, `self-hosted-sandboxes/docker`, names the example within the quickstart, and the file marks the key as safe to remove.

**What about `anthropic_cookbook`?** This key is also safe to remove. With the value `claude-quickstarts/self-hosted-sandboxes`, it lets Anthropic know which quickstart the agent originated from.

**How does an edit get published?** After a change to either part of the file, the frontmatter or the system-prompt text, run `ant apply` again. The `ant` CLI then publishes a new version of the same agent. Someone who deletes both metadata keys and leaves `tools` untouched would therefore reapply and end up with an updated version of the existing agent.